**Q: Same customer, same user profile, different Claude organization. Their spending limit for my app follows them, correct?**

It doesn't. Under Linked billing, part of the Claude Platform OAuth beta, the customer's own spend cap is what stops their usage of your app at a chosen amount. When you move the customer to another Claude organization by unlinking them and having them approve again, the first organization's spend cap for your app doesn't carry over.

Reusing the user profile is the right way to do the move, but it doesn't bring the cap along. If the customer counts on the amount from the first organization, tell them before the move that it won't transfer, so they can check which cap applies to the other organization.